Each time Omar edits a skill, a plugin or an output style file, he restarts his test session to see the change and then retypes the whole conversation.

The `Query` object in the TypeScript Agent SDK can pick up those files from disk while the session keeps running.

```typescript
await q.reloadPlugins();
await q.reloadSkills();
await q.reloadOutputStyles();
```

`reloadPlugins(options?)`, available from v0.2.85, brings in plugins installed or edited mid-session and resolves with the session's commands, subagents, plugins and MCP server status. `reloadSkills()` requires v0.3.163 or later and lists the skills available after the reload. `reloadOutputStyles()` requires v0.3.261 or later and lists the available style names.

Two options of `reloadPlugins()` need newer releases than the method itself: `holdOnCacheImpact` requires v0.3.268 or later, and `addPlugins` requires v0.3.301 or later. Omar checks his installed SDK version before passing either.